A freelancer must quote running costs for a brewery's tasting-notes generator built on Claude Opus 4.8. She expects 10 million input tokens and 2 million output tokens a month, and most of the work can wait until night.

Claude Opus 4.8 prices, per million tokens (MTok), are:

| Item | Price |
| :-- | :-- |
| Input | $5 |
| Output | $25 |
| 5-minute cache write | $6.25 |
| 1-hour cache write | $10 |
| Cache read | $0.50 |

At base rates the month costs $50 for input and $50 for output, or $100 in total. The Batch API takes 50% off both input and output, so sending the work that way brings the estimate to $50. If she adds prompt caching, both kinds of cache write cost more than plain input, while a cache read costs a tenth of it on this model.